**Worked example: handing off a coding task with Dispatch and computer use**

This example follows a case that Anthropic gave when it announced computer use in Claude Cowork and Claude Code. It relied on Dispatch, a feature for assigning Claude tasks from a phone, which Anthropic later retired in Claude Cowork.

A developer wanted code changes made while she was away from her desk. Her computer had to run macOS or Windows, the two systems that support computer use. She enabled the capability in the desktop app settings, left the desktop app awake and running, and paired it with the mobile app, as Anthropic's instructions described.

From her phone she assigned the task through Dispatch. Anthropic said users could tell Claude to spin up a Claude Cowork or Claude Code session for a report or a pull request, and her request was of the second kind.

Claude then used the computer on her behalf. In Anthropic's example, it could make changes in the IDE (her coding environment), run tests, and put up a PR, short for pull request. Computer use supplies this part: where Claude lacks access to the tools it needs, it points, clicks, and navigates the screen, and it can open files, use the browser, and run dev tools automatically with no setup required.

Anthropic gave two other examples of work done while the user was away: creating a morning briefing during a train ride, and keeping a 3D printing project moving according to its initial plan.